The editor of a directory site that compares AI developer features has a card template with three empty fields: model coverage, data retention and HIPAA. Today's card is for the Claude capability that lets the model decide by itself when a question deserves reasoning.

That capability is adaptive thinking, where Claude determines for each request whether to think and for how long. Its card reads like this:

* **Model coverage:** select models only, such as Claude Opus 5.6, Claude Sonnet 5.6 and Claude Haiku 5.5 on the Claude API. The list varies by platform.
* **Zero data retention:** eligible, with restrictions that apply to Covered Models.
* **HIPAA readiness:** eligible.

A bare "yes" in the retention field would drop the Covered Models restriction, so the editor keeps it on the card. The applicable endpoint for this data handling is `/v1/messages`.